**`POST /api/dashboards/db` in Grafana**

`POST /api/dashboards/db` creates or updates a Grafana dashboard, according to the grafana-api skill reference in Anthropic's claude-tag-plugins repository. Its request body looks like this:

```
{"dashboard":{...},"folderUid":"...","overwrite":bool,"message":"..."}
```

For an update, the existing `uid` and the current `version` go inside the `dashboard` object. The response contains `id`, `uid`, `url`, `status` and `version`. When there is a version conflict, the endpoint returns HTTP `412`.